**The same-token retry for Claude sign-in refreshes**

The same-token retry applies in three cases when refreshing under signing in with Claude, a Beta Service: a 429, a 5xx, or no response at all. The app resends the identical `refresh_token`, after waiting at least as long as any `retry-after` header says. If the earlier request had actually completed, the retry returns `invalid_grant`, and the app has to sign the person in again.